**Six internal tags, or none that match**

Moderators for a fan-fiction writing tool label problems with their own tags, sometimes six on one case and sometimes just "unsure". A developer must convert these labels into an answer for Anthropic about flagged messages.

In a response request to the beta Safety Cases API, `policy_categories` follows the `determination`. With `violation`, it holds one to four categories that the team confirmed, such as `cyber`. When a violation is confirmed but no category fits, the value is `other`. The values `benign` and `undetermined` return a 400 error, so "unsure" can't be passed along that way. With `no_violation`, the field is left out or sent as an empty list.

The converter limits the list to four confirmed categories, falls back to `other`, and sends "unsure" cases back to moderators, since a response closes the Safety Case permanently.